**What files come out of ppt-template-creator?**

Running the ppt-template-creator skill from Anthropic's anthropics/financial-services repository yields a folder named after the company, with two files in it:

```
[company]-ppt-template/
├── SKILL.md
└── assets/
    └── template.pptx
```

`assets/template.pptx` is the PowerPoint template itself, and `SKILL.md` holds the instructions for building presentations from it. That generated SKILL.md must be self-contained: every instruction is embedded in the file, so the new skill needs no reference back to ppt-template-creator, the meta skill (a skill that makes other skills) that produced it. The bracketed `[company]` is a placeholder that gets replaced with the company whose template is being packaged.